**Review comments on a Claude Code onboarding draft**

A teammate submitted these setup notes for developers running Claude Code 2.1.69 (March 5, 2026) or later:

```
1. Restart Claude Code after every plugin change.
2. Give each plugin its own git repository.
3. Start remote work with: claude remote-control
4. Hook events carry no field that identifies a subagent.
5. Drop any MCP server whose OAuth discovery fails.
```

**Line 1.** A restart is unnecessary for this. Version 2.1.69 added `/reload-plugins`, which activates pending plugin changes without restarting.

**Line 2.** That release also added the plugin source type `git-subdir`, which points to a subdirectory within a git repo, so a plugin can stay in a folder of the repository we already have.

**Line 3.** The command is valid because the name is optional. Adding one sets a custom session title that is visible in claude.ai/code. Suggested text: `claude remote-control --name "My Project"`, or `/remote-control My Project` as a slash command.

**Line 4.** This is out of date. Hook events gained `agent_id` for subagents, and `agent_type` for both subagents and `--agent`. Please also mention the `InstructionsLoaded` event, which fires when CLAUDE.md or `.claude/rules/*.md` files are loaded into context, and the `worktree` field (name, path, branch, original repo directory) that status line hook commands receive in a `--worktree` session.

**Line 5.** Try configuration before removal. When standard discovery fails, the MCP server option `oauth.authServerMetadataUrl`, added in 2.1.69, specifies a custom OAuth metadata discovery URL.